**Which part of computer use runs on my side? I'm sketching the architecture and can't tell where the mouse actually moves.**

The mouse moves in your environment. Claude's computer use tool (`computer_toolset_20260801`) is a client toolset, so the Messages API returns requests for actions and your application carries them out on a container or virtual machine that you control. For each `tool_use` block, your code takes the block's `input`, such as `{"coordinate": [640, 60]}` for a `left_click`, and performs that action. It then sends the outcomes back as `tool_result` blocks in a new `user` message and calls the Messages API again. Claude never connects to the desktop directly. A dedicated virtual machine or container with minimal privileges is a recommended precaution against direct system attacks or accidents.